Stopping a Slack channel's sandbox from sending requests through Agent Proxy to a particular host is done on a bundle's page in Claude Tag. Find the bundle in the **Bundles** tab, which sits under **Claude's access** in **Organization settings > Claude Tag**. Click **Add** in the **What's in it** area, pick **Domain**, then select **Block**. After completing the fields, confirm with **Block domain**. You can recognize the saved entry in the **What's in it** list by its **Blocked** badge.